Fatima's onboarding script at a language school keeps stopping halfway. It finishes the first Zoom call, then fails on the second for lack of permission, and she would like to learn about the gap before anything runs.

The chain validation pattern in the Zoom plugin's authorization-patterns reference (partner-built `zoom-plugin`, anthropics/knowledge-work-plugins) checks permissions for a multi-step operation before executing any step. `validateChainPermissions(operations, tokenScopes)` gathers every operation's `requiredScopes` into a Set and compares them with the token's OAuth scopes. It returns `{ valid: true }`, or `valid: false` with `missingScopes` and a message naming them.

```javascript
async function validateChainPermissions(operations, tokenScopes) {
  const allRequiredScopes = new Set();
  
  for (const op of operations) {
    for (const scope of op.requiredScopes) {
      allRequiredScopes.add(scope);
    }
  }
  
  const missingScopes = [...allRequiredScopes].filter(
    scope => !tokenScopes.includes(scope)
  );
  
  if (missingScopes.length > 0) {
    return {
      valid: false,
      missingScopes,
      message: `Cannot complete operation chain. Missing scopes: ${missingScopes.join(', ')}`
    };
  }
  
  return { valid: true };
}
```